**`resultType` in a `tasks/result` response (MCP SEP-2322)**

In SEP-2322 (Multi Round-Trip Requests), a Final Model Context Protocol proposal created 2026-02-03, `resultType` tells a client what a `tasks/result` response holds in the persistent, Tasks-based workflow. The value `"complete"` marks a finished task, and that result carries `isError`, a `content` array and a `_meta` entry naming the task. The value `"input_required"` comes with an `inputRequests` field instead. The SEP records the design as accepted; the current MCP specification is authoritative.

```json
{
  "id": 6,
  "jsonrpc": "2.0",
  "result": {
    "resultType": "complete",
    "isError": false,
    "content": [
      {
        "type": "text",
        "text": "Echo: Hello World!"
      }
    ],
    "_meta": {
      "io.modelcontextprotocol/related-task": {
        "taskId": "echo_dc792e24-01b5-4c0a-abcb-0559848ca3c5"
      }
    }
  }
}
```